An educator who wants a completion badge from a course on teaching and assessing AI fluency can earn one on Claude Academy. The path is to work through 4.5 hours of course material and then take the final assessment, which is offered after the course is finished. The course is Teaching AI Fluency, and its listing shows 1 quiz.